A paralegal says that a Claude.ai conversation she relies on has vanished from view, and she cannot tell whether it was renamed or removed. Sam, the office's IT generalist, traces it through the Claude Compliance API at `GET /v1/compliance/activities`, choosing types with `activity_types[]`.

The life of a chat shows in `claude_chat_created`, `claude_chat_viewed` and `claude_chat_deleted`. A rename falls under `claude_chat_updated`, which covers metadata such as the chat's name or model. `claude_chat_settings_updated` records changes to a conversation's settings, and `claude_chat_tags_updated` records tag values being set, changed or removed.

Failures have their own types. `claude_chat_access_failed` means that a user was denied access to a conversation, and `claude_chat_deletion_failed` means that a request to delete one failed.